The Computer Use Best Practices quickstart is where the Anthropic Computer Use Demo README sends developers looking for production-readiness patterns. Unlike the Docker-based demo, it runs natively on macOS with no container, and it pairs with Anthropic's computer-use best-practices guide. It shows common patterns for making computer-use agents more reliable and cost-effective: explicit tool definitions, image sizing and pruning, prompt caching, server-side compaction, batched tool calls, a sandboxed shell and trajectory recording.